`allowed_domains` and `blocked_domains` limit where the `web_search` and `web_fetch` tools of Claude Managed Agents can reach. They go on each tool's own entry in the agent toolset's `configs`, so each tool has a separate list. An entry uses one field or the other, with 1–64 plain hostnames, and subdomains are covered. A blocked `web_fetch` returns the error result `url_not_allowed`, while `web_search` leaves disallowed results out. The same entries accept `max_content_tokens` for `web_fetch` and `user_location` for `web_search`. Neither environment networking nor the Console's org-level web settings apply to these two tools.